Granola is described in the discover-brand skill of Tribe AI's Brand Voice plugin for Claude Cowork as an AI notepad for meetings. It captures two kinds of material, meeting notes and transcripts, and the skill regards both as valuable for discovering a brand. The notes in particular often contain summarized brand decisions and action items.